An account executive at a payroll software company has just connected a new sales tool to Claude and is looking at an empty chat box. She knows that happy customers sometimes move to other jobs and could buy again, and her manager keeps asking what the team finished last month. She is unsure how to phrase either request.

The Claude marketplace listing for the Unify plugin suggests two example prompts that match her needs. The first is "Find champions from my customer accounts who recently started new roles, get their verified emails and mobile numbers, and draft a sequence." It combines finding people, adding contact details, and drafting a series of outreach steps.

The second is "Show me the breakdown of tasks completed by reps over the last 30 days." That one concerns rep activity, which the listing names among the things users can ask about.